The Inference hooks endpoint is the complete URL that a Claude Enterprise administrator configures for the organization's AI security server, the service that returns allow or deny verdicts. Anthropic sends its HTTPS `POST` to exactly that URL and appends no fixed path suffix, which leaves the choice of path to you. Two constraints apply: the URL has to be the final destination, and the server has to respond without redirects.